**What can the ngrok plugin for Claude actually create? I'd like the exact tool names.**

Five creation tools appear on the ngrok plugin's listing in the Claude marketplace, each starting with `gw_create_`:

```
gw_create_cloud_endpoint
gw_create_ip_policy
gw_create_ip_policy_rule
gw_create_secret
gw_create_vault
```

Read by their names, they create a cloud endpoint, an IP policy, an IP policy rule, a secret and a vault. IP policies and IP policy rules have separate tools, `gw_create_ip_policy` and `gw_create_ip_policy_rule`. Secrets and vaults are likewise split between `gw_create_secret` and `gw_create_vault`.